Looking up vendor and tool information in the Cookiepedia database is something a Eulerian Technologies user can ask Claude to do. Configuration work on the consent side is available as well, spanning consent categories, TCF v2 vendors and the rules for cookie consent. These consent and cookie management (CMP) functions are provided by the Eulerian Marketing Platform MCP, according to its page on the Claude marketplace.